**Questions and answers on the Demographic and Health Surveys MCP**

*How large is the survey program behind it?*
The Demographic and Health Surveys listing on the Claude marketplace draws on The Demographic and Health Surveys (DHS) Program. The listing puts the program's reach at more than 90 countries, with 450+ household surveys that are nationally representative and that address population, health, and nutrition.

*How many tools does the MCP offer?*
There are 14 in total. Nine have names that begin with `list_dhs_`, and five do not.

*Which listing tools name the countries and surveys themselves?*
Three of the nine do: `list_dhs_countries`, `list_dhs_surveys`, and `list_dhs_survey_characteristics`.

*What are the other six listing tools?*
They are `list_dhs_indicators`, `list_dhs_tags`, `list_dhs_datasets`, `list_dhs_publications`, `list_dhs_geometry`, and `list_dhs_data_updates`.

*Which five tools fall outside the `list_dhs_` group?*
Two are search tools, `search_dhs_indicators_by_text` and `search_dhs_indicator_data`. Another two begin with `get_`, namely `get_dhs_indicator_profile` and `get_dhs_data_availability`. The fifth is `resolve_dhs_filters`, the only tool whose name starts with `resolve_`.

*With so many surveys and countries, how is a figure tied to its origin?*
The listing states that all results from the DHS MCP come with an appropriate citation. That citation gives the survey, country, and year, which tells a reader where among the program's 450+ surveys a number belongs.